A network engineer at a design studio notices that Claude Desktop fetches Cowork's workspace on newly updated laptops before anyone has started a Cowork task. On older installs, that download came at the first task, and she wants to know which setting governs the timing.

The answer is `disableAutoUpdates`, a managed configuration key. In Claude Desktop v2.26454.0 (2026-10-06), it took on a second job: it also decided when Cowork's workspace is downloaded. Unless the key is `true`, the workspace downloads in the background instead of at the first task. With `disableAutoUpdates` set to `true`, the background download does not happen and the workspace comes at the first task.

Since one key covers both behaviors, she cannot treat it as a download-timing switch alone: setting it to `true` is also the choice to disable automatic updates.